Suppose an API key has ended up in a file inside a Claude Managed Agents memory store, the public beta feature that carries text across sessions. Left there, it would be returned verbatim to later sessions that mount the store. Each change to the file has also been captured as an immutable snapshot, so the history needs attention along with the live file. The remedy has two parts, deleting the memory and redacting the affected memory versions.